**Hundreds of open connections just to hear about pauses**

Mei-Ling's backend launches a large number of spend-capped agent sessions for a logistics company. No one reads their output live, yet her monitor keeps an event stream open to each session only to spot the moment one pauses for reaching its spending limit.

Claude Managed Agents (session budgets use the `managed-agents-2026-04-01` beta) offers a webhook for this. A session budget is an enforced cap on one session's list cost, and a session that reaches it goes idle with the stop reason `budget_reached`. For fleets that are not being streamed, subscribing to the `session.budget_reached` webhook takes the place of holding a connection open.

Mei-Ling subscribes to `session.budget_reached` and drops the streams that existed only to catch pauses. The webhook fires once when a session hits its cap, and the payload tells her service which session it was.